After trying a language model on a long, many-step job, a software team lead at a retailer asks why it faltered even though it answered simple questions well. Accenture's outlook in Anthropic's 2026 State of AI Agents report offers two reasons. Standalone language models struggle with complex tasks because they lack external context, and because they can't take action independently. The remedy Accenture describes is to pair the models with conversational interfaces, which let users interact with AI through natural dialogue rather than rigid commands. According to Accenture, that pairing unlocks capabilities such as coding through dialogue. Accenture treats these interfaces as the key enabler for agents that it expects to handle complex workflows and team collaboration at scale in 2026.